**Can health records go through a workspace with Enterprise Frontier Safeguards on?**

*We're a platform reselling Claude, and I assumed the workspace with Enterprise Frontier Safeguards turned on was the right home for any kind of data. Does that include protected health information?*

No. Protected health information must never be sent to a workspace that has Enterprise Frontier Safeguards (EFS) on. Platforms that onboard customers to EFS on Claude Platform have to apply this rule to whatever they route to such a workspace. Anthropic's approval of a customer's user profile for EFS doesn't create an exception, so keep protected health information out of those requests even after the customer's EFS status is `active`.